**Q: How many plugins sit at the top of the claude-for-legal repo, and where are they registered?**

Anthropic's anthropics/claude-for-legal repository has twelve plugin directories at its top level:

```
commercial-legal/
corporate-legal/
employment-legal/
privacy-legal/
product-legal/
regulatory-legal/
ai-governance-legal/
ip-legal/
litigation-legal/
legal-clinic/
law-student/
legal-builder-hub/
```

The first nine cover practice areas. `legal-clinic` and `law-student` serve law school clinics and students, and `legal-builder-hub` handles community skill discovery and install with a trust gate. The plugin registry is the file `.claude-plugin/marketplace.json`. Partner-built plugins aren't part of that twelve, because they are kept separately under `external_plugins/`.